Split metadata depends on the state of the MCP server's connector. After the OAuth documents are edited for an MCP tunnel in Claude Enterprise, **Tunnel OAuth configuration** (the setting that holds OAuth URLs on the connector) has to be off. If no connector exists, an Owner adds one with the setting off. If the connector has the setting on, an Owner removes it and adds it again with the setting off, and members then reconnect. For any other connector, wait 5 minutes; Claude rereads the metadata at the next sign-in.